Scripts that depend on the Usage and Cost, Compliance, Admin, Models, or Message Batches endpoints have nothing to call on Amazon Bedrock's `bedrock-mantle` endpoint, because those endpoints are not offered there. Sending messages to Claude is a different matter. Prompt caching, thinking, citations, and structured outputs all work, and Resumable Messages works as a beta feature. Claude in Amazon Bedrock provides them through the Messages API, whose path is `/anthropic/v1/messages`.